All four demo APIs in anthropics/commerce-agents need the same host pieces, so the examples keep a shared copy of them. Those pieces are an app with middleware (`host.py`), a session store (`sessions.py`), routes for the storefront (`storefront.py`), a router for the merchant side (`merchant.py`), memory routes plus a fixture seeder (`memory.py`), and helpers for the mock backends (`*_fixtures.py`). The retail, travel, telecom and entertainment demos all draw on them from one folder, `examples/demo_common/`.